FactSet AI-Ready Data, the Claude marketplace listing that connects FactSet's financial data and analytics to Claude, names 24 tools under its "Tools" heading. All 24 names follow one pattern: each starts with the prefix `FactSet_`. Two examples are `FactSet_GlobalPrices` and `FactSet_Fundamentals`. The list opens with `FactSet_CalendarEvents` and closes with `FactSet_CorporateActivismGovernance`.